**What does the `/subpoena-triage` command in Anthropic's legal plugin actually do?**

`/subpoena-triage` is a skill in the litigation-legal plugin, titled Litigation Counsel, in Anthropic's GitHub repository anthropics/claude-for-legal. It handles the first pass on a subpoena that has been served on the company. Claude classifies the subpoena, analyzes its scope, the burden it imposes and the privilege questions it raises, and cross-checks it against the portfolio of matters the company is already tracking. Three work products come out: an objections framework, a compliance plan and a deadline calendar. The plugin's README says every output is a draft for attorney review and not a legal conclusion, so a lawyer still reviews, verifies and decides.